# Troubleshooting: A Mid-Conversation Tool Change Does Not Work

Mid-conversation tool changes are a beta Claude API feature that adds tools with `tool_addition` blocks and removes them with `tool_removal` blocks. When one fails to take effect, run through these checks.

**Is the model supported?** The list is Claude Opus 5, Opus 5.6, Opus 5.5, Opus 4.8, Claude Fable 5, Fable 5.1, Fable 5.2, Claude Mythos 5, Mythos 5.1, Mythos 5.2, Claude Sonnet 5.6, Sonnet 5.5 and Claude Haiku 5.5. Claude Sonnet 5 is excluded, even though Sonnet 5.5 and Sonnet 5.6 are included.

**Does the addition refer to an undeclared tool?** A `tool_reference` identifies a tool by name only:

```python
{"role": "system", "content": [
    {"type": "tool_addition", "tool": {"type": "tool_reference", "name": "get_forecast"}},
]}
```

Here `get_forecast` must already exist in `tools[]`, marked `"defer_loading": True` if it begins hidden.

**Is a full definition being sent where it is allowed?** A `tool_addition` can hold a complete definition in place of a reference under the `inline-tools-2026-09-15` header, on the Claude API, Claude Platform on AWS, Claude Models on Google Cloud (Anthropic managed) and Microsoft Foundry. That header covers ordinary additions and removals there as well.

**Is the removal misplaced?** This message must either come directly before an assistant message or close out `messages`:

```python
{"role": "system", "content": [
    {"type": "tool_removal", "tool": {"type": "tool_reference", "name": "get_weather"}},
]}
```

**Is a declared tool never called?** Look for `"defer_loading": True` on its entry. With this feature, a deferred tool is known to the request but absent from the model's context until a `tool_addition` names it.